The Saypage plugin in the Claude marketplace builds and hosts web pages, according to its listing. The page types it names are link in bio pages, menus, guides and recipe pages, and they are hosted on the user's own saypage.page address. The listing adds that Saypage sends these pages by Instagram direct message (DM) to followers who comment a keyword.